A noisy alert channel, high in volume and rarely actionable, is a poor candidate for Claude to watch; the alerts themselves should be fixed first. That advice matters for budgeting because, among the settings a team controls, channel coverage is the one that dominates token cost. The claim comes from `templates/routines.md` in Anthropic's oncall-kit, an unmaintained reference implementation, and it concerns the kit's alert-watch routine, which triggers a triage by Claude when a new alert lands.